**Claude quoted "this credential only works in channel sessions, not personal ones" to me, and a coworker saw something about "agent sessions". Are these two separate problems?**

They are the same problem. In Claude Tag, both reasons come with HTTP 403 and mean the same thing:

```
request blocked: federated connections work only in agent sessions
request blocked: this credential only works in channel sessions, not personal ones
```

The first is how the reason starts, so more text may follow it. Either way, the request came from a personal session, such as a direct message with `@Claude`. That session runs under your own account and lacks the agent identity a federated token names. Retrying won't help, and no setting changes this. Use the connection from a channel where it applies.